An editor at a cookbook publisher sees a dialog: the agent wants to take an action, approve or reject? The dialog works, but the C# code behind its buttons tells the agent nothing, so the job stays paused.

Claude Managed Agents (beta) waits for a confirmation event whenever a tool call's evaluated permission is `"ask"`. That holds for `BetaManagedAgentsAgentToolUseEvent`, `BetaManagedAgentsAgentMcpToolUseEvent` and `BetaManagedAgentsAgentCustomToolUseEvent`. The MCP event also has `McpServerName`, which the dialog can show beside the tool's name. Answer with the call's ID as `ToolUseID` and a `Result` of `"allow"` or `"deny"`:

```csharp
var events = client.Beta.Sessions.Events;
Task Send(BetaManagedAgentsEventParams e) => events.Send(session.ID, new() { Events = [e] });
Task Confirm(string id, bool allowed) =>
    Send(new BetaManagedAgentsUserToolConfirmationEventParams { ToolUseID = id, Result = allowed ? "allow" : "deny" });
```

Each button calls `Confirm(call.ID, ...)` with the editor's choice.